`AllowedCallers` on another tool can change which result block code execution produces in the Anthropic Go SDK. When a tool in the request lists code execution there, as `web_search_20260209` and later do by default, output can come back as a `CodeExecutionToolResultBlock` instead of a `BashCodeExecutionToolResultBlock`. It has the same `Content.Stderr` and `Content.ReturnCode`, plus `Content.Stdout` unless the result is encrypted.

```go
case anthropic.CodeExecutionToolResultBlock:
    switch b.Content.Type {
    case "code_execution_result":
        fmt.Println(b.Content.Stdout, b.Content.ReturnCode)
    case "encrypted_code_execution_result":
        fmt.Println(b.Content.ReturnCode, b.Content.Stderr)
    default:
        fmt.Println("error:", b.Content.ErrorCode)
    }
```